**Do I have to build the shell side myself if I want Claude to work from the command line, or does enabling the bash tool cover that?**

You build it. The bash tool on the Claude API is a client tool, meaning your code carries out the action and Claude only asks for it. With the tool included in a request, Claude replies with a `tool_use` block that names a shell command. Your application executes that command in a persistent bash session, one that it owns and keeps alive between calls, and sends the output back in a `tool_result` block. Claude never executes a command itself at any point in this exchange. If your application doesn't run the requested command, nothing runs.